**"How Anthropic uses Claude for legal work"**

"How Anthropic uses Claude for legal work" is a blog article that looks at the way Anthropic's own legal team uses Claude in daily practice. The work it describes runs across PIAs (privacy impact assessments), marketing review, and contract redlining. Anthropic's guide "Claude for the legal industry" includes the article in its list of resources.